Permission to use the company's GitHub takes days to arrange at a smart-thermostat maker. A firmware developer designing a changelog agent wants early warning about what access it needs, without being stopped mid-design to paste in a secret.

Claude Managed Agents onboarding, run with `/claude-api managed-agents-onboard`, splits credential handling into two moments.

The first is flagging. While the agent is being configured, each credential is named as soon as the design makes it relevant. When the proposal suggests an MCP server for GitHub, a connection to that third-party service, it also points out the credential this implies. Nothing is handed over yet.

The second is collection. It happens once, at session setup, when the run is about to be created. The developer can file the access request at the first moment and supply the result at the second.